A developer who wants to extend Claude's functionality in self-contained pieces can bundle written instructions, some metadata and, if the job calls for them, supporting files like a script or a template. Claude then picks the bundle up on its own when it applies. Anthropic calls these modular bundles Agent Skills, and each individual bundle is referred to as a Skill.